HasSubscribe1080POr720P, HasSubscribeTwo720P and HasSubscribeTwoShare are three of the reasons a canvas video subscription can fail, per the Zoom plugin's Windows Video SDK example. HasSubscribe1080POr720P (code 1) means an HD subscription at 1080p or 720p already exists. HasSubscribeTwo720P (code 2) reflects a maximum of two 720p subscriptions. HasSubscribeTwoShare (code 4) reflects a maximum of two share subscriptions. These reasons reach the app through the delegate callback `onVideoCanvasSubscribeFail`.